To track latency and token spend across Managed Agents sessions and Messages API requests while using Claude on Google Cloud, a developer needs an offering whose tracing spans both APIs. Those measurements come from OpenTelemetry traces, which follow a vendor-neutral standard that most observability platforms accept. Claude Models on Google Cloud (Anthropic managed) is the offering where OpenTelemetry tracing is available for the two APIs, on all Claude models.